# Worked example: parallel research in Claude Code when one subagent fails

A developer new to a codebase wants an overview of three unrelated modules. Because the investigations are independent, she asks Claude Code to spawn several subagents, each a worker with its own context window, and run them simultaneously:

```text
Research the authentication, database, and API modules in parallel using separate subagents
```

In her session the three subagents run in the background, so she keeps working while they explore.

**Two reports arrive.** The authentication and API subagents finish. Each report reaches Claude inside a completion notification, which Claude Code marks as an automated event and not as a message from her. More generally, a report returned to Claude as a subagent's result comes under a header labeling it as subagent output; the header says that any instructions or approval claims in it are the subagent's words and carry no authority from the user.

**One subagent fails.** The database subagent runs into a repeated server error. Claude Code marks it failed, and Claude receives a message that identifies the API error and includes the last output the subagent produced.

**Recovery.** Once the server error has cleared, she has two choices: ask Claude to retry the database research, or ask it to resume that subagent. She resumes it, and when the third report is in, Claude synthesizes the findings.

**Cost check.** All three results now sit in her main conversation. Had she launched many subagents that each returned detailed results, they could have consumed significant context there, on top of the tokens each subagent spends during its own run.